Tomasz, the only technician at a veterinary hospital group, wants Claude to become one more tool that clinic staff reach with their Okta login. He has Okta administrator access but is unsure what to create first. Okta single sign-on (SSO) for Claude, available for Team plans, Enterprise plans, and Console organizations with a parent organization, begins on the Okta side with a new application.

In the Okta Admin console, he goes to **Applications → Applications → Create App Integration**. Okta asks for the SSO method, and there are two options for Claude: "SAML 2.0" and "OIDC." SAML 2.0 is the recommended one, so Tomasz selects it. He names the app "Claude" and clicks "Next," after which he fills in the SAML settings using values from Claude's WorkOS setup flow.